**Q: Does `memories.delete()` wipe every trace of the text?**

No, it leaves the history in place. In Claude Managed Agents memory stores (beta), each change to a memory is kept as a memory version, and versions belong to the store rather than to the single memory. This Python call, where `mem` is the memory and `store` is its store, deletes the memory but not its versions:

```python
client.beta.memory_stores.memories.delete(
    mem.id,
    memory_store_id=store.id,
)
```

As a result, the audit trail also covers memories that have been deleted. To scrub sensitive content out of that history, use redact on the version endpoints (`client.beta.memory_stores.memory_versions.redact()` in Python). Redact removes a historical version's content and preserves the record of who did what and when.